With the go-ahead given and a way to compare old and new code approved, an architect named Hyun-woo asks what comes next in his team's language port, and which choices will be his.

Next is Step 1 of the `code-migration` skill in Anthropic's Claude Code Migration Kit, which creates the map and the rules. It runs once feasibility and the judge (the tests that run against both versions) are signed off. Claude does three things, each ending at its own gate:

1. Adapts a `scripts/depmap_*` script for the source ecosystem, using `prompts/01`.
2. Copies `templates/RULEBOOK.md` to `migration/RULEBOOK.md` and drafts it with the human.
3. Runs `prompts/02` for the gap inventory.

The rulebook work is divided. The policy decisions belong to Hyun-woo, while Claude surveys the codebase for the facts.